Nadia's service sends Claude both trivial file-naming chores and tangled debugging jobs. She has been adding phrases like "be quick" or "think hard" to prompts and wants a proper setting instead.

The TypeScript Agent SDK has one: the `effort` option of `query()`. It controls how much effort Claude puts into its response, and it works with adaptive thinking to guide thinking depth. The accepted values are `'low'`, `'medium'`, `'high'`, `'xhigh'` and `'max'`. The default is `undefined`, so a level has to be passed explicitly if she wants to choose one.

```typescript
import { query } from "@anthropic-ai/claude-agent-sdk";

for await (const message of query({
  prompt: "Find the cause of the intermittent test failure",
  options: { effort: "xhigh" },
})) {
  console.log(message);
}
```

For the naming chores, Nadia makes the same call with `effort: "low"`.